**Q: My understanding is that in anthropics/financial-services the skills are written once under the verticals, and the ones inside each agent folder are just copies. Have I got that right?**

Yes. In the anthropics/financial-services repository, skills are authored once in the vertical plugins, and every agent bundles a synced copy of the ones it needs. The two locations are:

```
plugins/vertical-plugins/<vertical>/skills/   # where skills are authored
plugins/agent-plugins/<slug>/skills/          # bundled, synced copies
```

A skill in Claude for Financial Services is a piece of domain expertise, a set of conventions or a step-by-step method. Claude draws on a skill automatically when it is relevant, so nobody has to invoke it by hand. The bundled copies are what make each agent plugin self-contained: installing the agent brings along the skills it uses.